The `product` dimension takes different values across the Claude API's organization analytics endpoints. On `/plugins`, only `cowork`, `claude_code` and `chat_cowork_unified` (Chat and Cowork unified, Cowork's features inside claude.ai chat) occur, since those are the only surfaces with plugin attribution. On `/artifacts`, the values are `chat`, `claude_code`, `cowork` and `chat_cowork_unified`, the surfaces that create artifacts. The `/apps/chat/projects` endpoint does not support the dimension at all and rejects a `product` entry in either `group_by[]` or `filter[]`.